**Claude Desktop will not start inference through the gateway**

Consultants at a small firm used to sign in through single sign-on before Claude Desktop reached the company's inference gateway. Now nothing gets answered, and the administrator sees one setting reported as invalid.

The setting is `inferenceGatewayAuthScheme: "sso"`. Claude Desktop v1.40609.0 (2026-08-27) deprecated that value in favor of a different key and value, `inferenceCredentialKind: "interactive"`, and accepted the old form until October 7, 2026, 12:00 PM Pacific Time. After the cut-off, `"sso"` is reported as invalid. Unless another credential field says how to sign in, the gateway connection has no credential and inference does not start.

The administrator removes the `"sso"` setting from the managed configuration and adds this in its place:

```json
"inferenceCredentialKind": "interactive"
```